A winery uses a custom typeface on its labels, and the owner asks why her reports do not use it. In Anthropic's small-business plugin, page fonts load from Google Fonts, which the plugin's artifact style guide calls the one host the Artifact sandbox allows. The house fonts are Zilla Slab (`--font-display`), Public Sans (`--font-body`) and IBM Plex Mono (`--font-mono`), loaded this way:

```html
<link rel="preconnect" href="https://fonts.googleapis.com">
<link href="https://fonts.googleapis.com/css2?family=Zilla+Slab:wght@500;600&family=Public+Sans:wght@400;500;600&family=IBM+Plex+Mono:wght@500&display=swap" rel="stylesheet">
```

When a business's brand font is not on Google Fonts, the guide says to keep the house default rather than fight the CSP, the content security policy. Its reason is that a close, working substitute beats a font that silently fails to load. If the winery's typeface is not on Google Fonts, her pages keep the three house fonts.